**Q: I'm new to the compliance feed. A teammate now owns a Claude Security scan project that used to be someone else's. Does that handover show up anywhere?**

It does. The Claude Compliance API lists activities at GET `/v1/compliance/activities`, and a handover appears there with the type `claude_security_scan_project_ownership_transferred` (object name `ClaudeSecurityScanProjectOwnershipTransferred`). It means that ownership of a Claude Security scan project passed to a member of the organization.

Every such record includes `actor` (who performed the transfer), `new_owner_id` (the person who now owns the project, in the form "user_..."), `scan_project_id` (the project that changed hands, in the form "spj_...") and `workspace_id`.

```
GET /v1/compliance/activities?activity_types[]=claude_security_scan_project_ownership_transferred
```